**TODAY, OFFSET, and INDIRECT in workbooks Claude edits**

TODAY, OFFSET, and INDIRECT are three Excel functions to give Claude for M365 instructions about when recalculation speed matters. TODAY, which supplies today's date, belongs in one cell, with other cells referring to that cell. OFFSET and INDIRECT recalculate at each recalculation, so ask Claude for direct cell references in their place. These forms keep formulas light, which shortens the time Excel needs for each step.